**I set an alert for any Claude span whose status isn't OK, and my streaming calls page me constantly. What should I really alert on?**

Narrow the rule. In production, alert on two conditions in Claude's OpenTelemetry spans: status `ERROR`, and the attribute `anthropic.message.stop_reason=max_tokens`.

`UNSET` on stream and event-stream spans is normal and shouldn't page anyone. For example, a Managed Agents event stream has no natural end, so closing it counts as a cancel and not a success, and every `anthropic.sessions.events.stream` span from the SDK is expected to show `UNSET`. A "not OK" alert fires on all of those. The spans are in beta, so names and attributes can change between versions; recheck alert queries when you upgrade.